**Keeping sent reminders in a Claude Sonnet 5.5 conversation history**

A progress-update reminder is a turn-scoped system message (in beta) that a harness adds after tool results to ask a quiet Claude Sonnet 5.5 for a status update. Although it is meant for a single turn, it should not be stripped out afterward. Include every reminder in the conversation history on each later request. Doing so leaves both the prompt cache and preserved thinking intact.